Correlating records across systems breaks when timestamps have no time-zone offset, so Claude for Manufacturing, an Anthropic plugin, asks for maintenance times in ISO 8601 with the offset included, for example `2026-09-08T06:12:00-04:00`. An open work order leaves its closing time empty rather than filling in zero, and a closed one must supply it. In the plugin's maintenance export spec these two fields are named `opened_at` and `closed_at`.